**I assumed the 00-warmup breakout in Anthropic's agent-sdk-workshop starts from a bare agent and I add pieces one at a time. Is that right?**

It works the other way around. The starting config of `00-warmup` comes with tools, subagents and memory all switched on. When you run it unchanged, it should feel like Stage 3 of the workshop's guided demo, the stage of the company-briefing agent in which all three are active.

```bash
./workshop breakout 00-warmup
```

From that full configuration, the exercise has you take things away. Dropping `"memory"` from `TOOL_CATEGORIES` is the first removal, and emptying `SUBAGENTS` is the second. You re-run after each change and compare the result with the earlier stages of the guided demo.